**`allowed-tools` and untrusted content (MCP Skills extension)**

`allowed-tools` is an example of a permission grant that a skill can carry. Under the MCP Skills extension (`io.modelcontextprotocol/skills`), such grants require explicit user approval for each skill, and so does code execution on the host side. The underlying rule is that hosts MUST treat skill content served over MCP as untrusted input.